**Test plan: acceptance cases for a Linked billing token refresher**

The component under test renews customers' OAuth tokens for Linked billing, a beta feature of Claude Platform OAuth. It exchanges a customer's refresh token for a new access token and refresh token before the current access token expires.

**Case 1: rotation is persisted first.** Stub a successful response. Assert that the returned `refresh_token` overwrites the one that was sent, and that it is written to storage before any caller receives the new `access_token`.

**Case 2: callers move to the new access token.** After a refresh, assert that nothing keeps using the earlier access token, which stops working within a few minutes.

**Case 3: no automatic retries.** Make the stub time out and count the outgoing requests. Neither the HTTP client nor any proxy on the path may resend by itself. A refresh token works once. One repeat within 30 seconds is allowed, solely to recover an answer that was lost, and a resend later than 30 seconds after first use ends the customer's connection, so they must be linked again.

**Case 4: serialization.** Trigger two refreshes for one customer at the same moment. Only one may run at a time for that customer.

**Case 5: replicas.** Start two instances of the service. Assert that they share a lock, taken before the customer's stored tokens are read and released only after the new ones are stored. This keeps a second instance from sending a spent token late.

**Case 6: storage permissions.** Try to read the secret store from a different service's identity, and expect a denial. Access tokens, refresh tokens and their expiry times should be readable by the refreshing service only.